**Decision guide: where to set web search and web fetch domain limits on Claude Platform**

**Which product makes the call?** For the Messages API, attach `allowed_domains` or `blocked_domains` to the `web_search` or `web_fetch` tool in the request. For Claude Managed Agents (beta header `managed-agents-2026-04-01`), put those fields on the matching entries in the `configs` array of the `agent_toolset_20260401` toolset, and keep each list to 64 domains or fewer.

**Allowlist or blocklist?** Pick `allowed_domains` when the tool should reach only a known set of hosts. Pick `blocked_domains` when the aim is to keep it away from particular hosts. An entry takes one of the two. In Managed Agents the choice is made per tool, so search and fetch do not have to match.

**Will the environment limit the tools already?** In Managed Agents, only a cloud environment with `limited` networking does so, by applying its `allowed_hosts` list. With `unrestricted` networking or a self-hosted environment, the environment imposes nothing on these tools, which run on Anthropic's servers and not in the sandbox. Per-tool lists are how the agent's own configuration narrows access there, and under `limited` networking they add a further restriction.

**Code or Console?** A Managed Agent can also be configured in the Claude Console. On the agent form, the **Built-in tools** card has rows for `web_search` and `web_fetch` where allowed or blocked domains are entered. Switch to the **Raw** view of the configuration for `user_location`, which localizes search results, and `max_content_tokens`, which caps fetched content.